The prototype is finished, and Nadia wants to retire the Claude Code cloud environment she built for it. A long refactoring session is still running there, and she worries that retiring the environment will stop it.

Archiving is the way to retire it. For an environment she created, Nadia opens it for editing, selects **Archive environment**, and confirms. A shared environment, one available to a whole Team or Enterprise organization, is archived by an Owner from the **Cloud environments** page in admin settings.

Sessions already running in the environment continue after it's archived, so the refactoring would go on. There is a catch if it depends on network secrets, the API keys that Anthropic's agent proxy adds to requests: archiving can end the session's access to them. Nadia's session calls a keyed API, so she lets it finish first.